At a ticketing marketplace, the platform team runs the SPIRE OIDC Discovery Provider on a public HTTPS address. That helper publishes the signing keys of their SPIRE trust domain. The team wants Anthropic to look those keys up by itself, so that the event-description writer can call the Claude API with its SPIRE token (a JWT-SVID) and nobody has to paste keys anywhere.

Workload Identity Federation covers this with a federation issuer in `discovery` mode. The team registers the provider's public URL, in the Claude Console wizard or through the Admin API:

```json
{
  "name": "spire-prod",
  "issuer_url": "https://oidc-discovery.prod.example.com",
  "jwks": { "type": "discovery" }
}
```

Anthropic requests `/.well-known/openid-configuration` from that URL, reads the `jwks_uri` it returns, and follows it to get the trust domain's signing keys. The URL must equal SPIRE Server's `jwt_issuer`, which becomes each token's `iss` claim.